**`PostToolUseFailureHookInput`**

`PostToolUseFailureHookInput` is the TypeScript Agent SDK input type for the `PostToolUseFailure` hook event. It extends `BaseHookInput` with `hook_event_name: "PostToolUseFailure"`, `tool_name`, `tool_input`, `tool_use_id` and an `error` string. Its optional fields are the boolean `is_interrupt`, the number `duration_ms` and `mcp_server` (Agent SDK v0.3.274 or later). Unlike `PostToolUseHookInput`, it has no `tool_response`.

```typescript
type PostToolUseFailureHookInput = BaseHookInput & {
  hook_event_name: "PostToolUseFailure";
  tool_name: string;
  tool_input: unknown;
  tool_use_id: string;
  error: string;
  is_interrupt?: boolean;
  duration_ms?: number;
  mcp_server?: McpServerProvenance;
};
```